`tab_opened` in `state_changes` tells Claude about a tab that a click created unprompted, sparing it a `list_tabs` call. With the Claude API's browser use tool (`browser_toolset_20260801`), place it on the click's `tool_result` (`"toolset_name": "browser"`), list all tabs, and mark the one your executor left active:

```json
[
  { "type": "text", "text": "Clicked element ref_5." },
  {
    "type": "browser_state",
    "tabs": [
      { "tab_id": "tab-1", "title": "Documentation", "url": "https://example.com/docs", "active": true },
      { "tab_id": "tab-2", "title": "Pricing", "url": "https://example.com/pricing" }
    ],
    "state_changes": [{ "type": "tab_opened", "tab_id": "tab-2" }]
  }
]
```